**An update plan should destroy and replace nothing**

While refreshing a customer-owned Google Cloud bucket for Claude's Enterprise Frontier Safeguards (beta), treat a failing plan, or one with any destruction or replacement, as a reason to answer `no` and contact your Anthropic account team. Before reaching that plan, you allow any newly added Anthropic accounts, overwrite your old file with the download from **Finish setup** (it asks for your project ID), and run `terraform init` plus the same apply command. Ten minutes after the apply, click **Test setup** or activate again. The trigger for this procedure is a message that the bucket comes from an earlier setup template.